**Briefing: who decides the book of record**

The `pre-meeting` skill in Anthropic's Claude for Financial Advisors plugin supports several products in some data categories. CRM context can come from Salesforce, Redtail or Wealthbox, and portfolio data from Orion Connect, Addepar or Envestnet/Tamarac. For custodial data it names Schwab, and for estate and tax status Wealth.com. When two connected systems hold the same data, one must be chosen as the book of record, the system Claude reads for that data.

The advisor makes that choice. The skill tells Claude to ask once its first household search returns, whatever came back: a match, several candidates, nothing, or an error it can't read. A name that fails to resolve does not license a search of the second system. "It isn't in this one, so let me check the other" is the move the rule forbids.

The choice can be made lasting. Claude is to offer the line "For the [household] household, treat [system] as the book of record for [data type]. Don't ask me to choose again for this household." The advisor pastes it into Settings → General → Instructions for Claude, a place Claude cannot write to.

In two cases the skill decides in advance. The household record in the CRM is the book of record, with the meeting-intelligence tool only adding color. The held-away alts check consults an alts platform only if the document isn't already reading its holdings.

Disagreements found after the pull also go to the advisor. A material fact on which two pulled systems differ becomes a blocking question before the brief is finalized, and the brief does not show both. Where the gap for one household runs to orders of magnitude, the Magnitude-Conflict Convention has Claude name the conflict and exclude the outlier's figures from all tables and totals.